"Is this control passing right now?" and "when did its attestation change?" are separate questions in claude.ai Security posture, and the Compliance API answers them in separate places. The second is about change over time and belongs to the Activity Feed. The first is about the present state, and it goes to the Security posture results endpoint, which holds nothing historical. A report that spans several organizations under one parent organization calls that endpoint once per organization, since a single call covers only one.